A warning icon beside a child organization's name on the API keys page of the Claude parent console doesn't mean the key has stopped working. It marks a key that was created from that child organization and works across every organization under the parent. Keys made in the parent console carry the parent's name in the Organization column instead. In centralized management (Enterprise plans, beta, admin.claude.com), both kinds are disabled, re-enabled, or deleted through the key's actions menu.